**Q: Our system has design constraints that everyone is supposed to respect, like how we call outside services. How does Anthropic's example CLAUDE.md capture that sort of thing?**

It puts them under a heading called Architecture Notes. In the sample project-level CLAUDE.md from Anthropic's guide "Scaling agentic coding across your organization", written for a cloud task scheduler, that heading reads:

```markdown
## Architecture Notes
- Task scheduling uses Redis queues for job management
- All external API calls must include retry logic and timeouts
- Database queries should use connection pooling for performance
```

The first bullet is a design fact: it names the queue technology that manages jobs. The other two are constraints on code. Retry logic and timeouts are required on all external API calls, and database queries should use connection pooling for performance. Redis is the sample project's technology.